A desktop publisher doing the final layout check needs to know which colors gains and losses should use, and whether an estimates table near the front is missing its number. The report template of S&P Global's earnings-preview-beta skill covers both.

Colors come from CSS classes. Positive values use `class="pos"`, green (#0d7a3e). Negative values use `class="neg"`, red (#c0392b). Flat values use `class="neutral"`, gray (#555). The row for the company being previewed uses `class="highlight-row"`, a light blue background.

Figures are numbered in sequence as "Figure 1:", "Figure 2:" and onward, and Figures 1-8 sit on pages 3-5. The Consensus Estimates table on page 2 is not numbered, so nothing is missing there. Under every chart and table goes the attribution "Source: S&P Capital IQ".